**Q: Before shipping a service based on Anthropic's Python example client for Claude Managed Agents async tools, what gaps do we need to close?**

There are three.

1. **Restarts.** The set of handled event IDs lives in memory and is lost when the process ends. To run each call once, record its event ID before starting it, and its result before sending it, in storage that outlives the client.
2. **Scope.** The example supports one turn at a time, and only on a session that the same process created. For a session your code didn't create, check `async_tools` in the session response.
3. **Subagents.** After a reconnect, the example can start a call whose subagent thread has already terminated. Track `session.thread_status_terminated` events as well, and drop such calls.